**`classifier_verdict` in `claude_code.tool_decision`**

`classifier_verdict` is an attribute of Claude Code's OpenTelemetry event `claude_code.tool_decision`, available in v2.1.301 or later. It holds the auto mode classifier's verdict on a tool call, or the reason Claude Code denied the call when no verdict came. The values are `"allow"`, `"block"`, `"no_verdict"` and `"unavailable"`. Plan mode calls carry it as well when the classifier reviews commands in plan mode. It isn't on every event: for example, it is absent when an allow or deny permission rule decided the call.